**Call prep (Claude Academy use case)**

"Call prep" is a use case in Claude Academy. It sits in the Sales category, runs in Claude Cowork, and is listed at about 10 minutes. The workflow produces a prep sheet for an upcoming sales call. That sheet covers two things a seller needs before the meeting: where the deal currently stands and what to ask on the call.